# Troubleshooting: "The block is bound to a different conversation"

**Applies to:** Messages API requests to Claude models with preserved thinking, including `claude-fable-5-2`, `claude-opus-5-5` and `claude-haiku-5-5`.

**Symptom:** a 400 error such as:

```text
messages.1.content.0: Invalid `signature` in `thinking` block. The block is bound to a different conversation. Remove the block, or set `thinking.block_binding.prefix_mismatch_behavior` to "drop_block".
```

**Confirm it is this error.** If the text ends right after "Invalid `signature` in `thinking` block", says "cannot be modified", or concerns `budget_tokens`, `temperature` or a prefilled reply, you have a different problem that `prefix_mismatch_behavior` might not clear.

**Where to look.** The thinking block failed the prefix check, which covers the content that precedes it. Search for your code's change ahead of the first block the API names. Where the API can tell, the message identifies the difference: `system`, `tools`, the first message or block that differs, missing or new content, or an earlier thinking block that is absent or out of order. The phrasing of that sentence can change, so don't match on it in code.

**If the setting has no effect.** A request without the beta header gets this added sentence:

```text
That setting requires the `thinking-binding-controls-2026-08-01` value in the `anthropic-beta` header.
```

Seeing it after you have sent the header means that the header never arrived, possibly because a proxy or library removed it. An error that ends `block_binding: Extra inputs are not permitted` points to the same cause, or to thinking being off.

**If you can't send the setting.** Delete the named block along with each later `thinking` and `redacted_thinking` block, because otherwise the error moves on to the next invalid one. With `role: "system"` messages or consecutive same-role messages in the history, delete all such blocks. Resend everything else, and leave the deleted blocks out for good.